Out of the box, every MCP server is off limits to a self-hosted Claude Managed Agents deployment. Opening one up starts with writing its exact hostname into `mcp.allowed_hostnames`. Next, check where the name resolves. If `tools.corp.example.com` points to a private address, the same hostname needs a second entry in `mcp.private_hostnames`, a setting that exists only in the file. That file is `compose.config.yaml` on Docker Compose, or the `server.config` value of the server Helm chart on Kubernetes.